# Sample notice to agent developers: returning to release 0.17

*An operator could send a message like this one to teams that build on a self-hosted Claude Managed Agents deployment.*

We're rolling our servers back to release 0.17. This affects you if your agents use workload authorization grants (WAG), the beta feature through which the server obtains an OAuth access token for each agent so that it can call an MCP server protected by an authorization server.

**Grants won't exist on the target release.** Release 0.17, like every earlier one, lacks them. It also can't start when `agent_identity.wag` is set, so we're removing that setting from the server configuration.

**Change your beta list.** Some clients send this header:

```
anthropic-beta: managed-agents-2026-04-01,self-hosted-2026-12-01
```

Drop `self-hosted-2026-12-01`. A 0.17 or earlier release refuses that beta on environment requests and on skill requests.

**Don't clean up your vaults.** We've saved the API's record of each active `wag` credential. Every one of those credentials must remain, and so must the vault that holds it. You may see an error that tells you to delete the credential. Leave it in place anyway.

**Don't ask us to allow these hosts.** In the 0.17 configuration, the host of each `wag` credential and each authorization server is excluded from the `mcp` lists and from `CMA_MCP__ALLOWED_HOSTNAMES`. If another setting lists them and blocks a server from starting, we'll remove them and any emptied entry from that setting as well.